**I'm testing a support bot that answers from policy documents. My instinct is one simple question per policy, like "what's the return window?" Does the Claude Cookbook's test generation example do the same?**

It aims for harder questions. In the notebook "Generate synthetic test data for your prompt template", `claude-sonnet-5-5` wrote a plan for an Acme Corporation support bot. The plan says a good test question needs information from more than one policy section and has a wrinkle, such as an item bought on sale or a return outside the window. That checks whether the bot reads the policies carefully instead of just matching keywords.

One generated question involved a blender bought on clearance whose motor smelled of burning. The customer wanted a refund and asked who pays return shipping, which touches both the returns and warranty sections.